# Growth Plan: From One Client to Twelve Hundred on the Claude Files API

A translation-agency platform stores each client's glossaries and style guides with the Files API, which keeps uploads in Anthropic's storage for reuse by `file_id`. The team mapped how the setup must change as clients are added.

**Prototype, one client.** Files sit in the Default Workspace. That arrangement separates nothing: every service account, and every user whose organization role allows API access, can use the Default Workspace besides any workspace they were added to.

**Second client.** Each client, or tenant, now gets a workspace of its own, accessed only with keys scoped to it. The workspace is the isolation boundary for files, so this gives each tenant's data hard isolation from the others.

**Approaching 1,000 clients.** An organization can have up to 1,000 workspaces by default. The forecast of 1,200 tenants exceeds that, so the team contacts its account team in advance.

**A possible move to a cloud platform.** On two platforms, the cloud provider's IAM controls workspace access and needs review first. Claude Platform on AWS lets an IAM policy name a workspace to grant or deny access. On Claude Models on Google Cloud (Anthropic managed), an IAM role spans every workspace in the project, so workspaces in one project do not limit who can read, use or manage their resources.

**Model tiers.** The Files API supports these candidates for the team's plans:

- Opus: `claude-opus-5-6`, `claude-opus-5-5`, `claude-opus-5`, `claude-opus-4-8`, `claude-opus-4-7`, `claude-opus-4-6`, `claude-opus-4-5-20251101`
- Sonnet: `claude-sonnet-5-6`, `claude-sonnet-5-5`, `claude-sonnet-5`, `claude-sonnet-4-6`
- Haiku: `claude-haiku-5-5`, `claude-haiku-4-5-20251001`